Who needs to hear about it, and how does the team rebuild? Those are the open questions at a sports analytics startup, which has just retired its early connection between Claude and the match database because of a leak.

The startup followed the "This is a beta tunnel" steps for a research preview MCP tunnel in claude.ai, ending with a permanent archive. The next step is to contact its Anthropic account team.

Whether to add a request depends on what the tunnel's page looked like. The startup's page showed no banner, only a **Tunnel token** whose value could be shown, which is what appears when an organization doesn't have access to MCP tunnels. In that case it also asks the account team for access to MCP tunnels, because that access is needed to set up a new tunnel.